A marketing lead keeps old launch reviews in her Downloads folder, and she starts the `product-legal` plugin from anthropics/claude-for-legal inside a project directory. The `cold-start-interview` skill includes an install scope check for this case. When the working directory is inside a project rather than the user's home directory, Claude is told to warn her once, before the orientation, that the plugin may be project-scoped, which means it can only read files in that directory. Claude then asks her to confirm one of two paths: continue with project scope and move the files into that folder, or pause and reinstall user-scoped as described in QUICKSTART.md. If her working directory is her home directory, the check is skipped silently.